The editor of a home gardening site notices that rival sites rank for dozens of subjects she has never written about. Some look close to what her readers want, and others look like a waste of her writers' time. She needs to tell the two groups apart.

The `content-gap-analysis` skill, part of the Keyword Research Skills plugin that Automations.app offers in the Claude marketplace, is meant for this sorting. According to the plugin's listing, it finds credible gaps from two inputs: competitor rankings and first-party coverage, meaning what one's own site already covers. The listing says to use it to distinguish related topics with missing pages from topics worth ignoring. For the editor, the first group holds subjects that fit her site but have no page yet, and the second holds subjects she can leave alone.